Path checks, size limits and cleanup of stale files do not come from Claude when an agent keeps notes between sessions. Claude's part is to request a file operation, and the developer's application is what reads, writes, moves or removes the data. Because execution happens in application code, protection has to be written there too. This division applies to the memory tool of the Claude API, declared in `tools` as `{"type": "memory_20250818", "name": "memory"}`. Its security safeguards are the responsibility of the developer whose application runs the requests.